Engineers who want to watch Claude Code update real legacy codebases can do so in live demos given by two Anthropic groups, the Applied AI team and the Claude Code team. Those demos make up an on-demand webinar whose speakers include Harsh Patel (Applied AI), Morgan Lunt (Claude Code) and Belinda Neal (Managing Director for Financial Services). Anthropic titled it "Modernizing Legacy Code with Claude Code."